Harvey's legal research feature searches across 500+ legal sources in 60+ jurisdictions, according to the Claude Marketplace listing for this Claude-powered legal AI platform. The listing says the result is a clear answer accompanied by citations, which the legal team can verify for itself. The source and jurisdiction counts are the provider's figures for its own product.